"Admin install" is how a Google Workspace super administrator deploys Claude for Google Workspace, the beta sidebar for Docs, Sheets, and Slides. Signed in as a super admin, open the Claude Marketplace listing, click "Admin install," then "Continue." Select "Everyone at your organization" or "Certain groups or organizational units" and pick the recipients. Review the data access and terms, tick the agreement box, and click "Finish." Users install nothing themselves; after they reload open files, Claude appears under Extensions.